**I'm new to Pinterest advertising. Is there something in Pinterest Ads Optimizer - Automations.app that checks whether my campaigns are doing what my business needs?**

The pinterest-ads-campaign-audit skill is the match. As the plugin's listing in the Claude marketplace puts it, the skill audits "Pinterest Ads campaign and ad group performance against the business objective." Two levels are examined, the campaign and the ad group, and the yardstick for both is the business objective. An audit here is a review: pinterest-ads-campaign-audit is one of 12 skills in Pinterest Ads Optimizer - Automations.app, and the listing describes all 12 as read-only.